# Troubleshooting: Delete project returns 409 (Compliance API)

**Applies to:** Claude Enterprise organizations deleting claude.ai projects with a Compliance Access Key.

**First check:** read the project's `is_coordinated` field. `false` marks a classic project, which bundles chats. `true` marks a project in the new projects experience, which holds remote sessions. In the new experience, a 409 means sessions block the delete, a 403 means organization settings refused it, and a timeout, 429 or 5xx belongs to partial deletes and retries. The rest of this entry concerns classic projects.

**Symptom:**

```json
{
  "error": {
    "type": "invalid_request_error",
    "message": "The \"claude_proj_01KGp4eZNug9ri4kE35RSppq\" project cannot be deleted as it has chats attached to it. Delete or detach all chats, and try deleting the project again."
  }
}
```

**Cause:** a classic project cannot be deleted while it still has a chat attached.

**Fix:**

1. Enumerate user IDs through List organization users. You need them because the `project_ids[]` filter works only alongside at least one `user_ids[]` value.
2. List the project's chats with `GET /v1/compliance/apps/chats?user_ids[]={user_id}&project_ids[]={project_id}`.
3. For each chat, either call `DELETE /v1/compliance/apps/chats/{claude_chat_id}`, which is permanent, or move the chat out of the project from claude.ai.
4. Call Delete project again.

**Follow-up symptom:** the project delete succeeded, yet its Cowork scheduled tasks still exist. This is expected. Delete project does not remove a classic project's scheduled tasks, and neither does any other Compliance API endpoint. Ask the user who owns each task to delete it in claude.ai.